Toffu, a plugin on the Claude marketplace, connects Claude to a company's marketing stack, meaning the set of accounts, tools and data a company uses for marketing. According to its listing, that stack has four parts: ad accounts, analytics, content channels and marketing memory. The ad accounts named are Google Ads, Meta Ads and LinkedIn Ads, with others also covered.